**I'm pretty new to Claude Code. Remote Control quit saying "Choose [1/2] (default: 1):" got no answer. Doesn't "default" mean it should just pick one?**

It didn't start, because that question went unanswered. The prompt asks you to choose a spawn mode for `claude remote-control`, and without a reply Claude Code prints:

```text
Remote Control did not start: "Choose [1/2] (default: 1):" got no answer. You can run `claude remote-control` and choose, or pass --spawn=same-dir or --spawn=worktree.
```

You have two ways forward. Run `claude remote-control` again and pick a spawn mode when asked, or state the mode on the command line so the question is skipped:

```bash
claude remote-control --spawn=same-dir
claude remote-control --spawn=worktree
```

Use one of those two values, and Remote Control has no need to ask.